Ice-time scheduling at a skating rink lives on an internal server. The developer has the server's address in a Python request and wonders how Claude's tool list gets tied to it.

With an MCP tunnel on Claude Platform (research preview), which reaches private Model Context Protocol servers, the Messages API request pairs two entries by name. `mcp_servers` declares the server, and an `mcp_toolset` entry in `tools` points to it through `mcp_server_name`. In the Python SDK, both go to `client.beta.messages.create()` alongside `betas`, `model`, `max_tokens` and `messages`:

```python
client = anthropic.Anthropic()

response = client.beta.messages.create(
    model="claude-opus-5-6",
    max_tokens=1000,
    messages=[{"role": "user", "content": "Use the hello tool to greet tunnel."}],
    mcp_servers=[
        {
            "type": "url",
            "url": "https://echo.YOUR_TUNNEL_DOMAIN_HERE/mcp",
            "name": "echo",
        }
    ],
    tools=[{"type": "mcp_toolset", "mcp_server_name": "echo"}],
    betas=["mcp-client-2025-11-20"],
)
```

Here the shared name is `echo`. For the rink's server, she swaps in its URL and uses one new name in both places. The tunnel must be active, and the request must be made in the tunnel's workspace.